# How to compact a Claude conversation and keep the thinking in recent turns

Use these steps when an application on the Claude API sends thinking blocks back to a model with preserved thinking, such as claude-sonnet-5-5, and wants recent turns to follow the compaction block intact. Compaction, in beta under the `compact-2026-09-04` header, has the API replace older messages with a summary block. The turns after that block are the kept turns.

1. **Pick the boundary from a past request.** Compact exactly the `messages` of a request you already sent. Claude's reply to that request becomes the first kept message. This satisfies two rules: the first kept message needs a different role from the last summarized one, and it can't be a mid-conversation `role: "system"` message. When either rule is broken, the API merges the first kept message into the last summarized message.

2. **Choose the model.** Run the compaction on a model with preserved thinking. The requirement applies to every compaction request made since a thinking block was produced. Sending all of them to the conversation's own model is one way to comply.

3. **Hold `system` and `tools` steady.** The compaction request carries the same values as the requests that generated the kept thinking, and so do the requests afterward. The one exception is a tool marked `defer_loading: true` that nothing has referenced.

4. **Assemble the next request.** Put the compaction block first, then the kept turns, each exactly as your history holds it. The kept turns must pick up directly where the summarized messages ended, with no message omitted or inserted at that point.

5. **Leave the summarized messages out.** The block covers them, and sending them again breaks a condition for the kept thinking.